**Our org has ZDR. Can I start sending traffic to Claude Opus 5.6 today, or is there a step first?**

That depends on which zero data retention (ZDR) arrangement you have. Claude Opus 5.6 requires 30-day data retention unless your organization is eligible to use it with ZDR.

- **Enterprise Frontier Safeguards ZDR:** you can use Claude Opus 5.6 under this arrangement.
- **Legacy ZDR**, meaning any other ZDR arrangement: check whether you can use the model before you move traffic. Not every organization can, and some need approval or must accept terms first.

For comparison, an organization on standard data retention changes nothing. On the Claude API, a request that doesn't meet the requirement returns a 400 error.